"Leak" and "compromise" name two levels of incident for a Claude Enterprise MCP tunnel. A leak is the case where one kind of token, either the connect token or the setup token, could be exposed. A compromise covers exposure of both tokens, a private key (your certificate authority's or your server certificate's), or an Owner's account. Each has its own response, so identify what was exposed before choosing one.